Reusing a loop that reads `next_page` and sends `page` works across most Claude Managed Agents (beta) lists, but not across the whole Claude API. Three areas paginate differently: Message Batches, Models and several Admin API endpoints. Their responses describe a page with `first_id`, `last_id` and `has_more` instead. An application that lists both sessions and message batches needs separate paging logic for the two, and the logic for batches is built on the parameters `after_id` and `before_id`.